**Worked Example: Logging a Call with `crm-autopilot`**

Suppose a business owner asks the `crm-autopilot` skill, from Anthropic's Small Business plugin, to log a meeting in HubSpot. The calendar event is titled "Pricing review" and relates to an open deal. Two people from the customer attended. One is already a HubSpot contact, and the other is not.

On its call path, the skill writes a Call engagement, type `CALL`. The event title "Pricing review" goes into `hs_call_title`, and a summary goes into `hs_call_body`. The calendar supplies `hs_call_duration`, and `hs_timestamp` is set to the start of the event. The engagement is associated with the contacts and with the deal.

For the existing attendee, `hs_object_id` is the contact property used for association with the deal and the activity. If there were ambiguity to resolve about who the person is, the skill would display `firstname`, `lastname` and `company` to the owner.

For the new attendee, suppose a contact is created on the fly. The invite gives a first name but no surname, and no email signature is available. The skill sets `firstname` and leaves `lastname` blank, since an unknown name stays empty. It sets `company` from the calendar organization if one is available; an email signature domain is the other permitted origin. The new contact is associated with the deal in the same operation, which makes the call appear on both the contact and deal timelines.

A third colleague was mentioned during the meeting but did not take part. The skill does not associate that person with the deal, because activity logging permits the association only for actual participants in the meeting or email thread. The finished record meets the rule that every activity links to the deal and to at least one contact.